`attested_by`, inside a control's `attestation` in the Compliance API's Security posture results response, names the person who attested. It is filled only when the API key holds one of two scope sets: `read:compliance_user_data` together with `read:compliance_org_data`, or `read:org_audit`. The `read:compliance_user_data` scope is not enough alone, and a key that holds only that scope receives a 403 from `GET /v1/compliance/organizations/{organization_id}/security_posture`.